Mechanism of action, modality, targets, development stage, synonyms, structures and ChEMBL relationships are the attributes that the Amass Connector listing in the Claude marketplace gives for its drug data. That data covers 22K+ harmonized drugs and molecules, a total that includes 5,200+ approved ones, by the listing's count. The Amass Connector names this collection DrugCore.